Some Claude plugin marketplace repos keep each entry in its own file, for example `.claude-plugin/plugins/<name>.json`. Two invariants apply to this layout, I6 (filename match) and I7 (no direct edit of the assembled marketplace file), and they become active once the CI action is told where the entry files live. In `validate-plugins` from anthropics/claude-plugins-community, the input that does this is `entries-dir`:

```yaml
          entries-dir: .claude-plugin/plugins
```